A custom content document lets you control the granularity of Claude's citations yourself. In the Claude API's citations feature, plain text and PDF documents are chunked into sentences automatically, whereas the content blocks of a custom content document are used as provided. Send this type when sentence chunking gives too little control, as with bullet points or transcripts. Citations into it then report a 0-indexed range of content blocks.